`cma-server.sandbox` is the Docker label that identifies sandbox containers in the self-hosted Claude Managed Agents Compose stack. These are the containers in which sessions run their tool calls. Filter `docker ps` on the label to list them:

```bash
docker ps --filter label=cma-server.sandbox
```

If an agent has just run `hostname` with the bash tool and reported a name starting with `cma-sandbox-`, that container appears in the list.